`chat_event:write` is a Zoom classic OAuth scope with the description "Manage your chat event info". It belongs to the Chat category of the classic scopes reference included in the Zoom plugin of Anthropic's knowledge-work-plugins GitHub repository. Only one API is associated with the scope there: Star or unstar a channel or contact user.